A public library has shared staff computers with Claude Desktop, and its systems administrator, Odalys, keeps finding add-ons that reach local files and tools. She has been uninstalling them by hand every few weeks, and they keep returning.

These add-ons are desktop extensions, local MCP servers packaged as `.mcpb` files. The lasting fix is a device key, a setting that her device management tool installs on each computer, in a configuration profile on macOS or under `HKEY_LOCAL_MACHINE` in the Windows registry.

Odalys sets `isDesktopExtensionEnabled` to `false`. On a computer with that value, extensions that are already installed stop loading, and members can't install new ones. The key applies whichever account signs in and takes priority over organization settings. It also rules out extensions that the organization itself uploads, so she leaves it off any machine that needs one of those.